**The `data` array and `type` field**

`data` is the array in which `GET /v1/compliance/activities`, part of the Claude Compliance API, returns its activity records. The records do not all share one shape. Each element has a `type` field that says which activity it represents and, with that, which additional fields it contains. A record whose `type` is `abuse_decision_received`, for instance, includes a `decision` field.

```json
{ "type": "abuse_decision_received", "decision": "blocked" }
```

The example shows only two of that record's fields.